The internal help contact setting is offered on two kinds of Claude plan, Team and Enterprise. Within an organization on either plan, Primary Owners and Owners are able to configure it. The setting names the person or team inside the organization whom members contact about access, seats, and features that the organization manages.